The "User Management (Create/List/Update)" example doc belongs to the rest-api skill of the partner-built Zoom plugin, a Claude plugin kept in Anthropic's knowledge-work-plugins GitHub repository. It targets the common forum questions about how to list users, create users and search users in Zoom. Four common tasks are covered: listing users with pagination, creating a user, updating a user's type or license, and deactivating or deleting users.